**The `tools` argument for an agent with per-tool web limits (Python)**

`tools` in `client.beta.agents.create` takes the agent toolset, and its `configs` entries restrict each web tool separately. This Python SDK call for Claude Managed Agents (beta header `managed-agents-2026-04-01`) confines `web_search` to two sites and gives it a `user_location`, then blocks one host for `web_fetch` and caps its content through `max_content_tokens`.

```python
client = Anthropic()

agent = client.beta.agents.create(
    name="Research Agent",
    model="claude-opus-5-6",
    tools=[
        {
            "type": "agent_toolset_20260401",
            "configs": [
                {
                    "name": "web_search",
                    "allowed_domains": ["docs.example.com", "arxiv.org"],
                    "user_location": {
                        "type": "approximate",
                        "country": "US",
                        "timezone": "America/Los_Angeles",
                    },
                },
                {
                    "name": "web_fetch",
                    "blocked_domains": ["ads.example.com"],
                    "max_content_tokens": 50_000,
                },
            ],
        }
    ],
)
```